**How do I test whether my machine can even reach the Claude Code download server? The install keeps failing and I suspect the network.**

The Claude Code installer fetches its files from `downloads.claude.ai`, so that's the host to test. On macOS or Linux, run:

```bash
curl -sI https://downloads.claude.ai/claude-code-releases/latest
```

In Windows PowerShell, use the same URL but type `curl.exe` in full:

```powershell
curl.exe -sI https://downloads.claude.ai/claude-code-releases/latest
```

The `.exe` matters. PowerShell treats plain `curl` as an alias for its own `Invoke-WebRequest` cmdlet, and that cmdlet rejects the `-sI` flags. Calling `curl.exe` explicitly gets around the alias. If the first line of the response shows a `200` status, you reached the server.